An engineer writing an internal wiki page for a genealogy site's record-transcription agent wants to list whatever in an outgoing request announces which software sent it, and what each item gives away.

A self-hosted Claude Managed Agents server sends two such fields. The `User-Agent` header names the server software and its version, and it appears on every model call and every request to list models. The label `cma-server` travels in the request body as `metadata.user_id` on some model calls: those to the Claude API, Microsoft Foundry, and gateways that accept Claude API requests.

Neither field singles out the genealogy site's deployment by itself, and the label is identical on every server. Where either one reaches Anthropic, Anthropic can use it to count usage of self-hosted Managed Agents. The wiki page needs one more line: on Claude API calls, the server's credential identifies the organization.